A bakery chain's shift-planning app is getting a new tab that shows which store managers took Claude courses. The developer reuses an Enterprise Admin API key that was made months ago for other administrative work, and the new call is refused with a message about permissions.

The tab depends on the Admin API's list of Claude Academy enrollments, the records of which member is in which course. A scope is a permission attached to a key, and `GET /v1/organizations/academy/enrollments` needs the one named `read:academy`. When a key lacks it, the endpoint returns a 403 with a message in this form:

```text
Missing required scopes. Got: {scopes} Needed: {scopes}
```

The message lists the scopes that the key has and the scopes that the request needs, so it is worth logging in full. To fix the tab, the developer creates a key that includes `read:academy` and sends that one instead.